The systems administrator supporting a genetics department gets two tickets on the same morning. One group's whole-genome variant job keeps running out of memory, and another group cannot get its analysis to use the graphics card.

Both tickets involve the nf-core Sarek pipeline, and the nextflow-development skill in Anthropic's bio-research plugin (knowledge-work-plugins repository) has fixes in its troubleshooting reference. When Sarek runs out of memory on whole-genome sequencing (WGS) data, it recommends these limits:

```bash
--max_memory '128.GB' --max_cpus 16
```

The second ticket concerns DeepVariant, a variant caller. For DeepVariant GPU issues, the reference advises ensuring that the NVIDIA Docker runtime is configured. The alternative it gives is to use CPU mode, with the warning that CPU mode is slower. She checks the runtime configuration first and tells the group that the slower route is available.